`mcp_servers` can itself be sent as an extra field from SDK code in self-hosted Claude Managed Agents. This matters because the SDK has no `auth` or `agent_token_header` field, the two MCP server entry fields that send an agent identity token (a signed JWT naming the agent). Normally you add the field to the entry as an extra field, or send the request as plain JSON. When an SDK's page shows extra fields only at a request's top level, pass the whole `mcp_servers` list that way, with `auth` or `agent_token_header` inside its entry.